**I want an alert when a scheduled Claude agent run is late. How much slack should I allow against the listed fire times?**

Allow for jitter. In Claude Managed Agents (beta), the timestamps in a scheduled deployment's `schedule.upcoming_runs_at` reflect the exact schedule you configured, but actual execution applies jitter to distribute load.

The jitter is up to 15 percent of the interval between runs, with a minimum of 5 seconds and a maximum of 9 minutes. For a job that runs every 10 minutes, 15 percent works out to 90 seconds. For a daily or weekly job, 15 percent would be hours, so the 9-minute maximum applies. Set your alert threshold beyond that allowance.